**Q: I figured a classifier schema for Claude had to be all strings, so I was going to ask for confidence as text and tags as a comma-separated line. Is that necessary?**

No. A schema for structured outputs, the Claude Platform feature that makes Claude's response follow a JSON schema, can combine different field types. This Pydantic class for the Python SDK uses three of them across four fields:

```python
from pydantic import BaseModel


class Classification(BaseModel):
    category: str
    confidence: float
    tags: list[str]
    sentiment: str
```

The confidence score is a number (`float`), the tags are a list of strings (`list[str]`), and `category` and `sentiment` are plain strings. Pass the class as `output_format=Classification` to `client.messages.parse()` with a supported model such as `claude-opus-5-6`, and a single request asks for all four values.